**Help-desk queue: four access tickets for Claude organizations**

An IT team supports both a Claude Console organization and a Claude Enterprise (claude.ai) organization. These tickets arrived in one morning.

**Ticket 1: "A product manager wants to try prompts in the Console organization."**
Assign `user`. It provides the Playground and nothing else. All five Console organization roles include the Playground, so a larger role adds nothing for this request.

**Ticket 2: "An engineer with `claude_code_user` can't create an API key."**
This is expected. That role adds Claude Code to the Playground. API key management comes with `developer`, just as billing management comes with `billing`.

**Ticket 3: "Our script can't set `developer` on an Enterprise member."**
The names `user`, `claude_code_user`, `developer`, `billing` and `admin` describe Console organizations. Claude Enterprise has a different role set, and through the API only `user` and `managed` can be assigned. Workspace roles (`workspace_user`, `workspace_developer`, `workspace_admin`, `workspace_billing`) are yet another list and shouldn't be confused with either set.

**Ticket 4: "Can we sync Enterprise groups and edit custom roles by script?"**
Groups and group members can be read and written. Custom roles can only be read, using the `read:members` scope. The Enterprise-only endpoints also cover spend limits and the Claude Enterprise Analytics API, and these organizations have members, invites, and usage and cost analytics (beta) as well. Ask the primary owner to create a key in claude.ai with the matching scopes, since an `sk-ant-admin` key is not the credential here. In current SDK releases the calls sit under `client.beta.organization`, for example `.rbac_groups` and `.rbac_roles`.